When only some files of the Cardputer Buddy app bundle need to reach a Cardputer-Adv, they can be sent over USB-serial as a subset, named with the `--files` option. Anthropic's cwc-makers plugin shows this with the Snake app in its `cardputer-buddy` skill, where `<PORT>` is the device's port:

```bash
python3 buddy/scripts/push.py --port <PORT> --files apps/snake.py
```

The script doing this work is `push.py`, one of the dev loop tools kept in `buddy/scripts/`.